# How to keep a local copy of an eligibility list current

These steps apply to platforms that Anthropic has approved to call the Claude API's beta Eligibility Lists endpoints. Other platforms cannot call them. An eligibility list comes in versions, and the aim here is to hold an intact copy of the newest version's file.

**1. Ask for the newest version only.** Call List Eligibility Lists, naming the list with `policy` and sending `limit=1`.

```
GET /v1/user_profiles/eligibility_lists
```

This endpoint orders the versions of the named list newest first, so a limit of one leaves the newest version.

**2. Compare IDs.** Check the returned `id` against the `id` of the version you hold. A different value tells you that the newest version has changed.

**3. Fetch the file.** Download Eligibility List returns the file of one version. Put that version's ID in the path.

```
GET /v1/user_profiles/eligibility_lists/{eligibility_list_id}/content
```

**4. Check the copy.** Measure the length of the downloaded file and compute its SHA-256 hash. Compare the length with the version's `file.size_bytes` and the hash with its `file.sha256`.

**5. Repeat the download on any mismatch.** One difference is enough. If the length is off, or the hash is off, download the file again and run the same two comparisons on the new copy.